**Cache eviction of the system message in Claude prompt caching**

Cache eviction removes an entry from Claude's prompt cache, and it can happen to a cached system message after more than 5 minutes without use under the default 5-minute lifetime. The multi-turn pattern in the Messages API accounts for this by leaving `cache_control` on the system message in every request, alongside the marker on the latest conversation block. If eviction has occurred, the next request adds the system message back to the cache.